The day after Priya locked down personal automation on her game studio's machines, the studio's own check that blocks certain tool calls went quiet as well. That check ships in a plugin that every Claude Desktop on 3P user receives from a marketplace marked `"required"`.

This is expected behavior. Hooks run at set points in a session, and `"allowManagedHooksOnly": true` in Claude Code managed settings stops more than the hooks that users add. It also stops the hooks of plugins that Claude Desktop delivers, including plugins from a marketplace whose `installationPreference` is `"required"`.

Two kinds of hooks keep running: those written under the managed settings' own `hooks` key, and those of a plugin that the same managed settings install and turn on. Priya can move the check under `hooks`, or have the managed settings install the plugin with `extraKnownMarketplaces` and `enabledPlugins`.